Secrets left in unencrypted form need encrypting before an old release of self-hosted Claude Managed Agents with an encryption key can use them. On Docker Compose, the new release does this job. Change to the new Compose directory and start its server:

```bash
docker compose up --build -d cma-server
```

Then, inside that container, map `x86_64` to `linux_amd64` or `aarch64` to `linux_arm64` and call the subcommand that performs the encryption, `reseal`:

```bash
docker compose exec cma-server sh -ec 'case "$(uname -m)" in x86_64) plat=linux_amd64 ;; aarch64) plat=linux_arm64 ;; esac; exec "/opt/cma-server/bin/$plat/cma-server" reseal -config /etc/cma-server/config.yaml'
```